**Saving an output style for a project from the TypeScript Agent SDK**

To change a project's output style so that it applies from the session's next request and also stays on disk, the value has to reach the project's local settings file, `.claude/settings.local.json`. The TypeScript Agent SDK merges it into that file when you call `updateSettings()` on the `Query` object with the `"localSettings"` source and the `outputStyle` key. No other key is allowed for that source, the value is a string, and sessions running over a remote transport can't make the call.